# How to supply and rotate a vault credential secret with the Anthropic Terraform provider

The `anthropic_beta_vault_credential` resource in the beta Anthropic Terraform provider takes its secrets through write-only arguments, for example `token_wo` and `secret_value_wo`. A write-only value travels to the API, and Terraform never saves it in state or in a plan. A deployment's GitHub repository token is handled the same way.

## 1. Declare the variable as ephemeral

Any variable that feeds a write-only argument should carry `ephemeral = true`:

```hcl
variable "mcp_token" {
  type      = string
  ephemeral = true
}
```

## 2. Pass it to the write-only argument

Set the credential's `token_wo` to `var.mcp_token`. Every write-only argument comes with a companion whose name ends in `_wo_version`, which here is `token_wo_version`.

## 3. Match the server URL

If the credential is for an agent's MCP server, make its `mcp_server_url` identical to the URL in the agent's `mcp_servers` entry. The URL is the only thing the API uses to pair the two.

## 4. Rotate by changing the version

After you replace the secret, supply the new value to the variable and change `token_wo_version` as well. The version change is what makes Terraform send the new value. Terraform has no means of noticing that a write-only value differs, and the API never returns secrets.

Before settling on a long-lived static token, check whether the service supports OAuth. If it does, an `mcp_oauth` credential with a refresh token is the preferred choice.